Users of an event-planning assistant sometimes type a new instruction and see an error. The logs show a 400 on `user.message`, and each time the Claude Managed Agents (beta) session was `idle`, which the developer had read as ready for input.

The detail that matters is the reason attached to the idle state. A session that is `idle` with `requires_action` has a tool call waiting on the client, for example a confirmation or a custom tool call from a workflow run's thread. In that state a `user.message` returns 400. The client has to answer the pending calls first and send the user's message afterward. Calls no longer wanted still get an answer: deny a confirmation, or return a custom tool result with `is_error` set to `true`. Async tools are the exception, since with them the `user.message` is usually accepted.